**Telling a group's setting from the organization-wide one**

A Plugin installation setting in a Claude Enterprise organization applies either to all members or to a single RBAC Group. Settings for a group are marked `type: "rbac_group"` and identify the group with `rbac_group_id`. The organization-wide setting is marked `{"type": "organization"}`. In responses from List Plugin Installation Settings, part of the Claude API's Plugins API, this marker is the object in the `target` field.